A running coach's nutrition app reads photos of food labels. The developer's first data model stored nutrients as an open lookup from nutrient name to amount, since that was how the database already held them, and the plan was to have Claude fill in the same shape.

Structured outputs in the Claude API work from a schema sent in `output_config.format`, and that schema should list every key of each object. A map, dictionary or record type names no keys, which leaves Claude nothing to fill. The app tracks a known set of nutrients, so it can spell them out. In the TypeScript SDK with Zod:

```typescript
const NutrientsSchema = z.object({
  calories: z.string(),
  protein: z.string(),
  carbohydrates: z.string(),
  sodium: z.string()
});
```

The schema is then passed to `client.messages.parse()` as `output_config: { format: zodOutputFormat(NutrientsSchema) }`. Converting the result to the database's lookup shape happens afterward in the app's code.